**How to retarget Claude's meta-summarization example from subleases to employment agreements**

Anthropic's legal summarization example has two functions. One summarizes a single text, and the other performs meta-summarization: it summarizes chunks of a long text, then asks Claude to combine them. The steps below use Python.

**1. Locate the functions.** Python calls them `summarize_document()` and `summarize_long_document()`. In TypeScript, Go and Java look for `summarizeDocument()` and `summarizeLongDocument()`, in PHP for `$summarizeDocument()` and `$summarizeLongDocument()`, and in C# for `SummarizeDocument()` and `SummarizeLongDocument()`.

**2. Rewrite the topic list once.** A single `details_to_extract` list feeds both stages. It is passed along for each chunk and reappears, joined with newlines, in the combining prompt:

```python
details_to_extract_str = "\n".join(details_to_extract)

final_summary_prompt = f"""...
<chunked_summaries>
{"".join(chunk_summaries)}
</chunked_summaries>

Focus on these key aspects:
{details_to_extract_str}

Provide the summary in bullet points nested within the XML header for each section. For example:

<parties involved>
- Sublessor: [Name]
// Add more details as needed
</parties involved>

If any information is not explicitly stated in the document, note it as "Not specified". Do not preamble.
"""
```

**3. Swap the format sample.** Replace `- Sublessor: [Name]` with a line suited to your documents, such as `- Employer: [Name]`. Keep the request for bullets nested in an XML header per section, the "Not specified" rule for absent information, and "Do not preamble."

**4. Review the role text.** The per-chunk request mentions sublease agreements in its prompts, so edit those. The combining request's system prompt, "You are a legal expert that summarizes notes on one document.", names no contract type and can stay.

**5. Leave the plumbing alone.** The final call still sends one user message and returns the first text block:

```python
return next(block.text for block in response.content if block.type == "text")
```